A dispatcher keeps dozens of routing rules in an admin screen and wishes an AI agent could suggest edits in a form she can review. Brandon Fuller, CTO of the legal document delivery company ABC Legal, built an agentic system for tuning how work gets routed, which he calls "deliveries-as-code." According to Anthropic's August 17, 2026 customer story, it started at Docketly, ABC Legal's 50-person sister company.

Docketly organizes its work around deliveries, and each delivery has its own ruleset for routing and handling. All 145 or so rulesets are single YAML files (plain structured text) kept in git rather than records in an admin screen. Tuning a delivery therefore means editing its file and opening a pull request, which is a proposed change that someone reviews before it is merged.